Seven tools make up the tool set of one diagram plugin in the Claude marketplace. Four of them have names ending in `_diagram` or `_diagrams`: `save_diagram`, `update_diagram`, `repair_diagram` and `list_personal_diagrams`. The remaining three are `display_mermaid`, `get_diagram_by_url` and `sign_in`. All seven belong to Mermaid Chart, the plugin whose listing says it validates Mermaid syntax and renders diagrams as SVG.